`event_id` is the field on an `event_delta` that says which previewed event the incremental content belongs to in Claude Managed Agents (beta). Java spells it `eventId`, PHP `eventID`, and C# and Go `EventID`. Ahead of the deltas, `event_start` signals that the event has started generating and supplies its `type` and `id` (`Type` and `ID` in C# and Go). Both event types are stream-only, go to connections that opted in with `event_deltas`, and are never persisted.